10Clouds Financial Institutions is listed at the Select tier among the Claude Marketplace's service partners. The firm calls itself an enterprise AI company that helps financial institutions and e-commerce organizations put Claude-powered solutions into production. It says it works through AIConsole, its proprietary platform, and a team of 100+ AI, banking and technology experts, enabling enterprises to launch AI agents, AI workflows and agentic commerce solutions at scale.